Shared environment variables feed every deploy at a subtitle-editing startup: `ORG_ID` holds the company's AWS Organizations id, and buckets get names like `subs.claude.store`. A developer wires both into Anthropic's bucket template.

Neither value suits the Enterprise Frontier Safeguards (EFS) CloudFormation template for Amazon S3. `OrganizationId` takes the Anthropic organization id, exactly as it was given, and never the AWS Organizations id. The stack's roles require an external id built from that value on every assume-role call, so with any other value Anthropic cannot use the roles.

`BucketName` allows lower-case letters, digits and hyphens, with no dots:

```yaml
AllowedPattern: "^[a-z0-9][a-z0-9-]{1,61}[a-z0-9]$"
```

A name such as `subs-claude-store` passes. If the file came from the Claude Console, `BucketName` is the name entered there, so that is the place to choose a valid one.